**Design note: selecting a build path for a shopping agent on Claude**

*Context.* Our team is building a shopping agent with Claude for an online store. We plan to start from Anthropic's commerce agent guide, which covers building shopping agents and merchant agents from an open-source blueprint. That blueprint runs on the Messages API, the Claude Agent SDK, and Claude Managed Agents, so adopting it leaves all three options open to us.

*Requirements.* We do not want to write the agent loop, meaning the code that drives the agent's work. We are a small team and would also prefer not to operate the process that the agent runs in.

*Option 1: Messages API.* This gives the most control, but it asks us to write the agent loop and to run our own tools and infrastructure. It fails our first requirement.

*Option 2: Claude Agent SDK.* The SDK provides the agent loop and tool execution, which meets the first requirement. They run in a process that we operate, which conflicts with the second.

*Option 3: Claude Managed Agents.* Anthropic hosts the agent loop, tool execution, and runtime. Of the three options, this one moves the most implementation away from us.

*Decision.* Options 2 and 3 both free us from writing the loop, so the choice between them depends on where the loop runs: in our own process with the Agent SDK, or hosted by Anthropic with Managed Agents. We are choosing Claude Managed Agents. If we later want to operate the process ourselves, the same blueprint also runs on the Claude Agent SDK.